**I measured my latency changes on one Claude model. The gains carry over if I switch models, right?**

Treat them as estimates only. A change measured on one Claude model is just an estimate on another, so a measured latency search tests it again where it would be used. After sweeping model x effort x thinking on your eval, you carry forward the best configurations, each being one setting of those three. Every combination of changes, meaning a set switched on together, then runs on each configuration carried forward. Put all the results in one table so the pairings of configuration and combination can be compared directly.